The Informatica plugin for Claude shows a glossary lookup and a safe-usage request among the example prompts in its marketplace listing. The glossary example reads: "What does 'active subscriber' mean in our business glossary, and which datasets implement it?" The safe-usage example reads: "I want to build a churn report. Which certified datasets should I use and what usage restrictions apply?" The plugin provides governed catalog discovery for Informatica Intelligent Data Management Cloud.